**Q: Can I leave the date off the tool search type? If so, what am I actually getting?**

You can. The Claude API's tool search tool, a server tool with no beta header, accepts `tool_search_tool_regex` and `tool_search_tool_bm25` as undated aliases, and each resolves to the latest dated version. The dated types are `tool_search_tool_regex_20251119` and `tool_search_tool_bm25_20251119`, so write those if you want the version fixed in your request.

The choice between regex and BM25 is a separate matter from versioning. They are variants, two search algorithms that were released together, and neither supersedes the other. Pick the algorithm first, then decide between the dated type and its alias.